**Location data in plain text citations**

Citations for plain text sources in the Claude API report locations as character positions. These positions pinpoint exactly where in the text Claude found each piece of information. They take the place of the page numbers, `start_page_number` and `end_page_number`, that come back when the cited document is a PDF. A plain text source is a document block whose source has type `text` and media type `text/plain`.